Telling an agent to only look at pages does not ensure that external sites stay unchanged, since some sites alter data in response to a request that merely fetches a URL. An agent in Claude Managed Agents (beta) also acts on behalf of the developer, so it can leave accounts and records on a site or break the site's terms of service. These are among the risks to weigh before giving a cloud environment access to every host outside the general safety blocklist through `unrestricted` networking.